**A proxy token that another process rotates**

When some other process keeps rewriting an egress proxy token in the same file, the Claude Code self-hosted runner can keep up with it: it rereads the file on every proxy connection, trims the contents, and sends them as the value of `Proxy-Authorization`. The runner is the process that executes cloud sessions in a self-hosted environment, a public beta on Team and Enterprise plans. Either `HTTPS_PROXY` or `HTTP_PROXY` must be set, on v2.1.238 or later. The setting is `--proxy-authorization-file <path>`, or `SELF_HOSTED_RUNNER_PROXY_AUTHORIZATION_FILE` as a variable. It has no default value and excludes `--proxy-authorization-command`.